**Decision guide: which event to send to a Managed Agents session on Amazon Bedrock (beta)**

The `events` array of Send Events (`POST /anthropic/v1/sessions/{session_id}/events`) accepts six kinds of event. Choose by what you need to do.

| Need | Event |
|---|---|
| Say something to the agent | User message (`user.message`) |
| Pause the agent | User interrupt (`user.interrupt`) |
| Confirm or deny a tool execution request | Tool confirmation |
| Return a custom tool's output | `user.custom_tool_result` |
| Add privileged context | System message |
| Answer an `agent.mcp_elicitation` event | `user.mcp_elicitation_response` |

**Where should a custom tool result get its id?** Copy the id of the `agent.custom_tool_use` event into `custom_tool_use_id`, a string of 1 to 128 characters. Waiting for `session.status_idle` to list it under `stop_reason.event_ids` is unreliable, as that event can be much delayed or never come. Set the optional `is_error` flag to say whether the execution failed.

**Which block fits the output?** The optional `content` array takes four block types:

- Text, for regular text content.
- Image, with a `source` of base64 data, a URL (`type: "url"` plus `url`), or a previously uploaded file (`type: "file"` plus `file_id`).
- Document, with a base64, URL, file or plain text `source`, and optional `title` and `context` fields.
- Search result, for a web search result.

**Can events be batched together?** A request containing an elicitation response is restricted: its only permitted companions are other `user.mcp_elicitation_response` events and `user.interrupt` events. Adding a user message or a custom tool result to it fails with a 400 error, so send those separately. The request also fails with 400 where the service lacks MCP elicitation support. Since events apply in sequence, placing a `user.interrupt` after an `accept` means no tool call is made, provided the interrupt reaches the thread.